**Underscores and `plugin_` in MCP tool names**

A tool name like `mcp__my_server__list_issues` in a Claude Agent SDK session can belong to an MCP (Model Context Protocol) server whose key is `my.server`, since dots, spaces, and similar characters in server names turn into underscores. Likewise, a server that comes from a plugin has a server portion beginning with `plugin_`, known as the plugin-scoped form. Entries in `allowedTools` and permission rules use the converted full name, following `mcp__<server-name>__<tool-name>`.

| Key in `mcpServers` | Full tool name |
| :- | :- |
| `github` | `mcp__github__list_issues` |
| `my.server` | `mcp__my_server__list_issues` |